**Listing only one Workspace's MCP tunnels**

By default, listing MCP tunnels through the Anthropic Admin API covers every Workspace in the organization. To see the tunnels of a single Workspace, a caller adds that Workspace's `wrkspc_`-prefixed ID to the request URL:

```
GET /v1/organizations/tunnels?workspace_id=wrkspc_01AbCdEfGhJkLmNpQrStUvWx
```

The optional parameter doing the filtering is `workspace_id`. It belongs to the beta List Tunnels endpoint, which is deprecated, superseded by the Claude API's `/v1/tunnels`, and available only until its migration window ends.